`organization_ids[]` filters the Activity Feed of Anthropic's Compliance API by organization, and it has one limit to remember. A request that includes this filter leaves out activities that belong to an account. It is therefore not the way to read an organization's sign-ins and sign-outs. For those, call the feed with a key that is restricted to that organization.